"The room lookup failed. Now who decides what happens next?" asks a developer building a scheduling helper for a podcast recording studio. Her draft answers that question in Python, with separate branches for resubmitting, for questioning the user, and for giving up.

On the Claude API, that decision can be left to the model. A tool's outcome is returned to Claude in a `tool_result` block. If the block carries `is_error: true`, Claude (in her case `claude-opus-5-6`) reads the accompanying error text and has three ways forward:

- It can call the tool again with corrected input.
- It can ask the user for clarification.
- It can explain the limitation that blocked the request.

Her code's job shrinks to putting the failure message in the block's `content`, setting the flag, and sending the block in the next request. Claude receives both the flag and the text and responds accordingly.